A genealogy service priced its record-transcription agent by multiplying one fixed number by the count of requests, and the real bill came in higher. The agent has Claude view scanned parish registers on a desktop, enlarge faded handwriting, and save notes to files.

The fixed number was only the definition overhead of the computer use tool. A session also consumes tokens for what the application sends back. Every screenshot and zoom image returned in a tool result is billed as image input, and tool execution results returned to Claude count as well. An agent that enlarges many faded entries returns many images.

If the note-saving relies on the bash tool or the text editor tool alongside computer use, those tools have their own token costs, separate from computer use. The response `usage` reports the exact count for each request.